**What to do about "This call was not run" in Claude Code**

`This call was not run` is how Claude Code tells Claude that a shell command you approved was not executed after Claude Code restarted. The message reports the shell's current directory and ends with instructions for Claude:

```text
If the command still makes sense, cd to the directory it was meant for and make the call again; it may need approval again.
```

Your part is to let Claude continue and to answer the prompt if you're asked to approve the command once more.